Chiara runs a lab instrument through a vendor's control panel and would like Claude to handle the clicking. She hesitates, assuming that a single switch would expose her mail, calendar and every other program on the Mac.

Computer use in the Claude Code CLI doesn't work that way. Enabling the built-in `computer-use` MCP server gives Claude no blanket access to apps. The first time Claude needs a particular app in a session, a prompt appears in the terminal. It lists the apps Claude wants to control, any extra permissions being requested, such as clipboard access, and the number of other apps that will be hidden if Claude is going to take full control of the screen. Chiara reads the list and chooses **Allow for this session** or **Deny**. Apps with broad reach, such as Finder, carry an additional warning in that prompt.